`permissions.blockReadsExemptPaths` (Claude Code v2.1.315 or later) accepts an array of absolute paths to local files or folders to exempt from the `blockReadsOutsideWorkingDirectories` block, and it is unset by default. When a path is a symlink, include the link and its target. Its scope is Host only, meaning it takes effect only through the `--settings` flag, the Agent SDK's `settings` option, or the SDK's `applyFlagSettings()` method. The key does nothing when the `--restricted` flag is used, or in a background session on v2.1.323 or later.